Covered, missing or conflicting: these are the three verdicts a team gets when it describes a planned practice and asks what it means for the privacy policy. Each gap comes with proposed wording, and the answer also recommends timing. To reach those verdicts, Claude compares the plan with both the recorded commitments and the policy document itself, checking data categories, purposes, third parties, retention, user rights and disclosure. That is how policy-monitor, a privacy-legal plugin skill in anthropics/claude-for-legal, behaves in direct query mode.